Before signing off on an automated tuning run for a wedding-planning assistant on the Claude API, the manager asks for "the same quality, cheaper". The plan in front of her mentions only the score.

An optimizer optimizes exactly what is registered. In one measured search, a hillclimb (round-by-round improvement against an eval) that targeted quality alone raised cost per deliverable by 75%.

For a cost-subject-to-quality goal, three pre-registered adoption gates are the objective, and they are written into the plan sign-off:

- **Quality band:** the held-out score stays within a named band of the current setup, stated before running.
- **Cost margin:** the candidate is strictly cheaper beyond a registered margin, at the stated pricing basis.
- **Mechanism:** the predicted cause, such as fewer tool calls, appears in the measurements.

A candidate change is adopted only if all three pass.